The start time of a local Zoom recording comes back through a `time_t` variable that the app passes to the recording controller. In the Windows example of the partner-built Zoom plugin, this happens only after the permission check `canStartRecording()` succeeds:

```cpp
time_t startTime;
SDKError err = g_recordController->StartRecording(startTime);
```

A failed check ends the attempt without recording. If the failure led to a permission request, the listener's privilege callback runs the attempt again after the grant. The example wraps this check-then-start logic in one function, `attemptToStartRecording()`.